Ten seconds is the approval time claimed for a reorder line whose math the owner can see. A recommendation that gives only a number, such as "order 240", is said to be reconstructed by hand on every occasion. That contrast is the stated reason for showing the calculation on each line, from sales rates through target and pack rounding to cost, and the claim belongs to the reference file of the inventory-planner skill in Anthropic's small-business plugin.